SuperLawyer, Law&Company's Korean law plugin in the Claude marketplace, works with a user's own case materials as well as with general legal questions. Its MCP server supports analysis over documents held in the user's case knowledge bases, which are the per-case stores where those documents are kept. The listing gives case records, documentary evidence and briefs as examples of such documents.